A learner's rows can vanish from an organization's Claude Academy report either reversibly or for good. Leaving the organization is the reversible case: everything for that person drops out, even earlier completions and badges, and returns if they come back using the same Claude account. Deleting Academy data, or deleting the Claude account itself, is the permanent case. Admins will see both effects in Org reports, the feature that lists current members' course activity.